Amara administers Claude Code for a data team that already has several layers of checks on tool calls. Before adding one more in a mod, she needs to know where it would sit: ahead of the team's existing hooks, behind them, or after the person has already been asked.

The event she would handle is `tool.check`, where Claude Code decides whether a tool call may run. A hook, meaning a function the mod registers for that event, runs at a fixed point. `tool.check` fires after the `PreToolUse` hooks run. It fires before the permission prompt, before auto mode's classifier, and before a `PermissionRequest` hook. So the team's `PreToolUse` hooks have finished by the time Amara's code runs, and nobody has been prompted about the call yet.